`comment_action` is the field of the `claude_artifact_commented` activity that states which action was recorded on a published Claude artifact's comments. The activity comes from the Claude API endpoint `GET /v1/compliance/activities`. The field takes one of 15 values: "activate_thread", "asked_resolve", "create_thread", "deactivate_thread", "delete_comment", "delete_thread", "edit_comment", "move_thread", "reopen", "reply", "resolve", "send_to_claude", "session_resolve", "unsend_to_claude" or "unspecified". The actions recorded include new threads, replies, an author rewriting a comment, and a thread resolved by a Claude session.